Assembled Assist, the Claude-based AI agent and copilot from the support operations company Assembled, is credited with four operating results in Anthropic's case study of the company. It increased customer satisfaction by 20% while decreasing support spend. It cut escalations by over 50%. Cases solved per hour improved by more than 30%. It also automated over 50% of cases while maintaining 90%+ customer satisfaction.